`anthropic-beta: managed-agents-2026-04-01` and `anthropic-version: 2026-10-21` are the two Anthropic headers shared by the example requests for the Claude API's beta Run Deployment Now endpoint. They appear in the curl example for `api.anthropic.com`, in the one for Claude Platform on AWS and in the one for Google Cloud (Anthropic managed), written like this:

```bash
-H 'anthropic-version: 2026-10-21' \
-H 'anthropic-beta: managed-agents-2026-04-01' \
```